**How do I keep my Claude Code mod's render hook from drawing in panes that aren't mine?**

Check `e.requestId` at the top of the hook. A pane is a sidebar beside the transcript in a wide fullscreen terminal, or a framed region above the prompt otherwise. Register a `ui.render` hook for the `Pane` component, and return `next(e)` when the request isn't for your pane's `id`:

```javascript
on('ui.render', { component: 'Pane' }, async ($, e, next) => {
  if (e.requestId !== 'heat') return next(e)
  const { Text } = $.ui.resolve(e)
  return Text({ children: ['Drawn only in the heat pane.'] })
})
```

This hook draws only in a pane whose `id` is `heat`, so your mod has to open one with that `id`. Do it from a command:

```javascript
$.ui.open({ id: 'heat' })
```